**`audience` in a Kubernetes WIF rule: two places, one value**

`audience` belongs both in a Workload Identity Federation (WIF) rule for the Claude API and in the pod's `serviceAccountToken` projection, with identical values. A rule that lacks the matcher also accepts the cluster's default-audience tokens, which every pod already has projected. Always requiring it causes Anthropic to reject those tokens.

```json
"match": {
  "subject_prefix": "system:serviceaccount:inference:inference-worker",
  "audience": "https://api.anthropic.com"
}
```

```yaml
- serviceAccountToken:
    audience: https://api.anthropic.com
    expirationSeconds: 600
    path: token
```